Rosa maintains the billing code for an online shop and needs to add support for multiple currencies. The change will reach across many files, and she is nervous about letting an assistant start editing before she knows how far it will spread. Plan mode in Claude Code is meant for larger or riskier changes like this one. It shows her the file list before any edits happen, so she sees the scope first.

The Claude Code prompt library, a page of copy-paste prompts, has a prompt for planning a multi-file change before touching code:

```text
plan how to refactor the payment module to support multiple currencies. list the files you would change, but don't edit anything yet
```

Rosa replaces the module name and goal with her own details, then reads the list of files before any of them is changed.